To have the model think on Opus 4.7, Opus 4.8, Fable 5/5.1/5.2, Claude Opus 5, Claude Opus 5.5, Claude Sonnet 5.6 or Claude Opus 5.6, a Claude API request can't specify a thinking token budget. These models answer the budget form, `thinking: {type: "enabled", budget_tokens: N}`, with a 400 because it has been removed. The setting that takes its place is `thinking: {type: "adaptive"}`.

```json
{
  "model": "claude-opus-5-6",
  "max_tokens": 4096,
  "thinking": {"type": "adaptive"},
  "messages": [{"role": "user", "content": "Plan the database migration."}]
}
```